**App deletion and the Test users list in Linked billing**

Deleting an app and editing its **Test users** list both end connections in Linked billing, the Claude Platform beta feature that bills an app's usage to a customer's Claude organization. Their reach differs. Deletion ends every customer connection at once, while removing a test user ends the connection that this user approved. In both cases Anthropic sends the affected customer no email.